**We use a custom authorization service. Can we still have risk detection?**

*Single tenant, supported inference provider, self-hosted Claude Managed Agents. The only unusual piece is our own authorization service. I assumed tenancy was the sole blocker.*

Your own authorization service is a blocker too, so risk detection isn't available on that deployment. Tenancy is only one of three setups that rule the feature out:

1. You use your own authorization service.
2. The server is set up for several tenants.
3. The server is set up to reject calls with no workspace.

Any one of them is enough. On a server set up for several tenants, setting `risk_detection.serve` to `true` yourself doesn't force the feature on. It keeps the server from starting.